**Does vulnerability scanning require joining a special program first?**

Daniel manages application security at a logistics company. He has heard of Claude Mythos and assumes that pointing it at his company's code means getting into Anthropic's Cyber Verification Program, so he has put the idea off.

He doesn't need that access. Claude Security, the beta capability in Claude.ai that continuously scans codebases for vulnerabilities and suggests patches for review, is powered by Anthropic's full family of models, and Claude Mythos is among them. Cyber Verification Program access is not a requirement for using it.

The prerequisites that do apply are different ones. Daniel's organization must have an active Claude Enterprise account, every user needs a seat that includes Claude Code, Claude needs access to the repositories, and an admin must enable the feature at claude.ai/admin-settings/claude-security.